**Q: I'm done experimenting with the assistant-ui Managed Agents quickstart. How do I clean up?**

Usually you keep things. The agent and environment are durable and reused, and sessions are cheap, so you can archive them from the sidebar or leave them. To tear everything down, archive both resources with IDs read from `claude-lock.json`, the file `ant apply` wrote:

```bash
ant beta:agents archive --agent-id "$(jq -r '.resources["./agents/spreadsheet-analyst.md"].id' claude-lock.json)"
ant beta:environments archive --environment-id "$(jq -r '.resources["./environments/spreadsheet-analyst.yaml"].id' claude-lock.json)"
rm claude-lock.json   # so the next `ant apply` creates fresh ones
```

Removing the lock file is the last step, and it makes the next `ant apply` create a fresh agent and environment.